Marta is writing the authentication check for her company gateway's `/v1/models` route and needs to know where Claude Code puts each kind of credential. Her colleagues use a mix of tokens, API keys, a helper and company sign-in.

That route is called by Claude Code's gateway model discovery, the opt-in startup lookup for Anthropic Messages gateways. On v2.1.248 or later, which sends both headers, they are filled like this:

* `Authorization` holds `ANTHROPIC_AUTH_TOKEN` as a bearer token. Without that variable, it holds the `apiKeyHelper` value as a bearer token.
* `x-api-key` holds the API key Claude Code resolved, for example `ANTHROPIC_API_KEY`.
* If the helper's value is the only credential, the same value shows up in both headers.
* With company sign-in, `Authorization` carries the sign-in's token and `x-api-key` is left out.

Her check therefore can't require `x-api-key` from company sign-in users.